**Q: In my experience the only dial for cost versus smarts is which model you call. Still true with Claude?**

Not anymore, at least on the Claude models that support the effort parameter. Several do. Effort trades intelligence for speed and cost on the model you're already using, and tuning it often works better than swapping in a different model.

Two practical points follow. First, confirm that your model supports effort, because support covers several Claude models rather than being a given. Second, don't pick a level by instinct. Begin at the recommended effort level for your model, run your evals, and adjust from what they show. On Claude Opus 5.6, for instance, you might try a lower level for efficiency once quality is met.